**Launch checklist: user profile IDs from AWS accounts to Amazon Bedrock**

Work through these items before production traffic to Claude on Amazon Bedrock starts carrying user profile IDs, the identifiers that attribute each request to an end customer.

1. **Confirm the organization.** If your end customers also reach Claude through the Claude API, all profiles belong in the organization that serves them there. That gives a customer the same profile and ID on the Claude API, Amazon Bedrock, Claude Models on Google Cloud (Google managed) and Microsoft Foundry. An organization created just for Bedrock, or one reserved for your internal usage, shouldn't hold them.
2. **Check whether you offer zero data retention (ZDR) to end customers.** If you do, agree with your Anthropic account team on how traffic will be separated, and finish that plan before any link is made.
3. **List every AWS account that will send IDs.** Each one needs its own link to the organization that creates the profiles.
4. **Pick the link route for each account.** An account that needs Enterprise Frontier Safeguards or ZDR always has its link started from AWS, and your account team can tell you how. Any other account is linked from the Verification Portal.
5. **Report the links.** Tell your account team which accounts you linked.
6. **Exclude Claude Opus 4.1.** It is the one model that doesn't accept a user profile ID, and a request to it that includes the ID can fail with a `400`.
7. **Exclude batch inference jobs.** These shouldn't carry the ID either.
8. **Record the gaps.** Whatever is sent without an ID, including the traffic in items 6 and 7, isn't attributed to any end customer.